**How to write prompts for Claude's Databricks integration**

The Databricks integration gives Claude access to an organization's internal data through Unity Catalog. It can run custom functions, use AI Search (semantic search over indexed documents and datasets, formerly called Vector Search), and ask Genie to translate plain English into SQL. The steps below help you prepare a request.

1. **Say exactly which data you want.** "Analyze customers" is too broad. Try "Show me our top 20 customers by…" and finish the sentence with the measure that matters to you.
2. **Use "find similar" wording for pattern matching.** An example is "Find feedback that mentions issues like this complaint." AI Search can find conceptually similar content even when the exact keywords differ, which helps with related issues, similar transactions and comparable situations.
3. **Ask for a plan before a complex analysis.** Work of this kind may take multiple steps, such as a database query, a function call and a document search. Have Claude propose its approach, then review that proposal.
4. **Keep your own access in mind.** If you signed in with your own Databricks account, Claude is limited to the data that you can access. The same rule covers functions: Claude can execute only those that your account has permission to use in Unity Catalog.